# The Inspector V2 milestones in the Model Context Protocol community

The Inspector V2 Working Group of the Model Context Protocol (MCP) community is building Inspector V2, a new web-based MCP inspector redesigned from the ground up for maintainability and reliability. Its work lives in the `modelcontextprotocol/inspector` repository. The group's first charter was adopted on 2026-04-11 to comply with SEP-2149, and Co-Lead Cliff Hall is recorded as the author of that change.

The charter measures the project against seven success criteria, each tied to one of three deadlines: the end of Q1, the end of Q2 or the end of Q3. Two criteria fall at the end of Q1, four at the end of Q2 and one at the end of Q3. All seven are targets, so they describe what the group plans to deliver by each date.

The two criteria due at the end of Q1 cover the browser interface and the shared code beneath it.

The first concerns the Web Inspector UI, the browser-based inspector built on Mantine and TypeScript. By the close of Q1 it is meant to be complete, with what the charter calls "dumb" components wired to real MCP and Inspector Core interfaces.

The second concerns Inspector Core itself, a new shared-code architecture that gives every Inspector front-end (Web, command-line and terminal UI) a common set of MCP and protocol interfaces. The Q1 goal for Inspector Core is a finalized architecture. Merging it and running it end-to-end with the front-ends belong to the later Q2 criteria.